Claude via AWS AI Factories, which runs Claude in a customer's own data center on a deployment AWS builds and operates, is available in approved geographies. To get started, a customer contacts its Anthropic account team about workloads where regulatory, security, or data sovereignty rules require data to stay in its data center.